The Windows Filtering Platform (WFP) filters that Anthropic Sandbox Runtime (srt) installs on Windows key on the SID, or security identifier, of the dedicated `srt-sandbox` account. As a result, `windows-install` requires no logout afterwards. The installing user's own network, services and every other principal on the machine are unaffected by the filters, even though the filter set itself is installed machine-wide.